Where does a finished tide-model run belong when Claude's last reply was never kept? The developer of a sailing route planner had been appending a fresh `user` message every time, even after discarding a reply.

The planner uses async tools on the Claude Messages API: it answers a slow call immediately with a `tool_result` whose `status` is `"running"` and delivers the outcome later. Sometimes a response isn't worth adding to `messages`, for example because it's empty or because `max_tokens` stopped it in the middle of a tool call. Once that response is left out, the `user` message that the planner sent last is still the end of `messages`. The tide model's result goes inside that same message. A message can hold only one result for each call, so the planner first looks for an existing block with that `tool_use_id`. If requests send `thread`, check that field's rules before changing an earlier message.